Devon, an analyst, picks a zip file in Claude Desktop's import dialog and gets the message "That export was made in another organization." The file came from a laptop he used while signed in to a different agency's deployment.

The cause is a tenant check in Claude Desktop for Claude for Government. A tenant is your agency's Claude for Government deployment. Every export zip file carries the ID of the tenant as a label, and the import checks that this label matches the tenant you're signed in to. Moving data between computers therefore requires being signed in to the same tenant on both. Devon's fix is to choose a zip file that was exported in the tenant he's signed in to now. Both computers also need Claude Desktop 6.6395.0 or later on the same operating system.